After removing a clock reading from the system prompt of a travel-itinerary agent, a developer expected cached reads to return. Instead, the reported problem changed from the system prompt to the tool list, and it looked as if the fix had caused a new bug.

This is how cache diagnostics on the Claude API reports. When it compares a request with the one named in `diagnostics.previous_message_id`, the `cache_miss_reason` in the response describes the earliest divergence only. Further differences might be hidden behind it until it is repaired, so a `tools_changed` result that follows a fixed `system_changed` can be an older problem coming into view.

The working method is to fix whatever `type` is reported first, send another pair of requests with the `diagnostics` object on both, and read the result again. The developer repeats this until no `*_changed` type appears.